The `warn-sensitive-files` example rule in the hookify plugin (anthropics/claude-plugins-official on GitHub) checks file paths with this regular expression:

```
\.env$|\.env\.|credentials|secrets
```

The `|` characters separate four alternatives, and any one of them is enough for a match. `\.env$` matches a path that ends in `.env`, and `\.env\.` matches a path that contains `.env.`. The last two alternatives match a path containing the text "credentials" or the text "secrets". Hookify, which builds hooks from markdown rule files, shows the rule's warning message when the pattern matches.